An audiovisual integrator is writing Windows software for a factory's conference rooms. It must adjust the meeting interface, let engineers mark up what is on screen, support H.323, and let field staff dial in by phone. She searches the Zoom headers for names that begin with `GetMeeting` and end in `Controller`, and none of the four turns up.

Several Zoom Windows Meeting SDK getters depart from the `GetMeeting[Feature]Controller()` naming. The Zoom plugin's architecture guide, in Anthropic's knowledge-work-plugins repository, lists these:

- `GetUIController()`: UI controls
- `GetAnnotationController()`: annotations
- `GetH323Helper()`: H.323 support
- `GetMeetingPhoneHelper()`: phone dial-in

The first two lack "Meeting". `GetMeetingPhoneHelper()` ends in "Helper", and `GetH323Helper()` differs in both ways. The guide's 3-step pattern still covers them, since its first step is to get the controller or helper for the feature.